**Three Docker Compose hosts, one wrong tunnel ID**

Say a Claude Enterprise MCP tunnel runs on a first host and two added hosts, setup issued the server certificate, and one added host has the wrong `TUNNEL_ID`. The other two machines need no changes. Fix the bad host's `.env`, store a connect token there because its ID changes, and give it alone a copy of the first host's certificate, which puts the correction into effect. Stored-domain removal and the setup rerun are both skipped in this added-host-only case.